**How do I get my work out of Claude as a normal file?**

If the work is an artifact, meaning a doc, deck, sheet, or similar piece Claude built in the panel beside your conversation, use Export. You can reach it two ways: open Share, or open the artifact's title menu. Choose Export from either one, then pick the file format that suits wherever the work is going. For a Claude Slides deck, for example, that could be PowerPoint or Google Slides. Exporting is for cases where the work has to leave Claude. If your teammates only need to view or edit it with you, sharing the artifact's page lets them do that directly in Claude.